**Does Anthropic's guidance on privacy requests about training data apply to me? I'm on Claude Max and mostly use Claude Code.**

Yes, it does. The Anthropic Privacy Center guidance on privacy rights requests relating to training data is written for Anthropic's consumer products, such as Claude Free, Pro and Max. Claude Code is included when it is used by an account on one of those plans, which matches your setup. The line falls between consumer and commercial products: offerings such as Claude for Work and the Anthropic API are handled in a separate Privacy Center article, so someone using those products should read that one instead.